**Q: Building my own sandbox image for a self-hosted Claude Managed Agents server. Is there anything from the release archive I'm supposed to copy in, or are the packages enough?**

Copy in two scripts, which run before the worker starts:

| From the archive | Destination in the image | Purpose |
| --- | --- | --- |
| `image-build/with-repositories.sh` | `/usr/local/bin/cma-with-repositories` | Clones one session's repositories |
| `image-build/with-egress.sh` | `/usr/local/bin/cma-with-egress` | Points the session's tools at the egress gateway, if your server runs one |

The installed names differ from the archive names, so rename them as you copy, and make both files executable. Then place them ahead of the worker's command, as in `cma-with-egress cma-with-repositories ant beta:worker run ...`, unless the image runs the archive's `kubernetes/sandbox/worker.sh`, which does that for you.